**Q: Starting a team session versus a solo one in Claude Managed Agents: does my Python client pass anything about the team?**

It passes nothing about the roster. The list of agents available for delegation is resolved from the coordinator's own config, so `sessions.create()` names only the coordinator and has no roster argument:

```python
session = client.beta.sessions.create(
    agent=orchestrator.id, environment_id=env.id, async_tools={"type": "enabled"},
    budget={"type": "limit", "max_list_cost": {"amount": "2500", "currency": "USD"}},
)
```

The addition to remember is `budget`, which a session should get whenever its coordinator has dynamic workflows on, and they're on by default for `multiagent_20261001`. The amount is in cents, so "2500" here is $25. The SDK sets the `managed-agents-2026-04-01` beta header itself.